**Design note: verifying payment authorization before analyzing behavior**

*Context.* The Claude Cookbook's fraud-review agent, built on Claude Managed Agents with MongoDB Atlas and Python, examines flagged transactions, supports each recommendation with MongoDB retrieval signals delivered through host-side custom tools, and stops for a human on risky cases. The payments it reviews were initiated by agents, which raises a first question: did a user authorize this payment?

*Mechanism.* AP2 (Agent Payments Protocol), an open protocol for agent-driven commerce, answers it. Its two mandates, a Checkout Mandate and a Payment Mandate, are cryptographically signed, tamper-evident digital objects that prove authorization and form an auditable chain.

*Order of work.* The agent calls the `verify_mandates` tool before any behavioral analysis and acts on the verdict, which covers validity, whether constraints are satisfied, and double-spend. Signing and verification use ES256 JWTs and stay encapsulated in `ap2_mandates.py`.

*Key handling.* The notebook plays AP2's "Trusted Surface", creating a fresh keypair on every run and signing mandates for the pending cases:

```python
from cryptography.hazmat.primitives import serialization
from cryptography.hazmat.primitives.asymmetric import ec

ts_private_key = ec.generate_private_key(ec.SECP256R1())
AGENT_PK = (
    ts_private_key.public_key()
    .public_bytes(serialization.Encoding.X962, serialization.PublicFormat.UncompressedPoint)
    .hex()
)
mandates = attach_mandates(coll, PENDING, agent_pk=AGENT_PK, ts_private_key=ts_private_key)
```

`coll` is the transactions collection and `PENDING` lists five transaction IDs. The private key never leaves local Python state for the agent, a tool result or MongoDB.

*Storage.* Signed mandates and receipts sit in MongoDB alongside the transactions, and the same cluster receives the decisions and the append-only audit trail.